**"Before you start": a plan-first instruction**

"Before you start, tell the user..." begins a system prompt addition for agentic coding with Claude Opus 5.6. It counters the model's tendency to sometimes call tools before describing its plan, and it requests brief updates at major steps, plan changes, and slow launches:

```text
Before you start, tell the user in a sentence or two what you plan to do. While you work, give the user a short update alongside your next tool call whenever you start a major new part of the work, change your plan, or launch something slow.
```